**Interpreting a decoded Idira SWA token, one field at a time**

Suppose a Kubernetes workload uses spiffe-helper to keep a JWT-SVID in a file. The JWT-SVID is the short-lived token that Idira Secure Workload Access (SWA) issues with the workload's SPIFFE ID, and Workload Identity Federation exchanges it for access to the Claude API. Decode the file inside the application container with `jq`, never in a web-based decoder, since the token is a live credential:

```bash
jq -rR 'split(".")[1] | gsub("-";"+") | gsub("_";"/") | @base64d | fromjson
 | {iss, sub, aud, lifetime: (.exp - .iat)}' "$ANTHROPIC_IDENTITY_TOKEN_FILE"
```

`split(".")[1]` takes the payload, the two `gsub` calls convert base64url to base64, and `@base64d | fromjson` decodes and parses it. Compare the four results with the table.

| Field | Expected | If it differs |
| --- | --- | --- |
| `iss` | The issuer URL you registered | Apply the fix for the failure reason that the Claude Console reports |
| `sub` | The SPIFFE ID your rule matches | Apply the fix for the reported reason |
| `aud` | Contains `https://api.anthropic.com` | Request the JWT-SVID with the Anthropic audience |
| `lifetime` | `3600` or less, unless you raised the issuer's maximum | Lower the trust domain's `jwt.token_ttl`, or raise the issuer's maximum lifetime in the Claude Console |

A `lifetime` of `7200` against an unchanged maximum is the case behind `jwt_lifetime_too_long`.

The `sub` row has an extra use when SWA is set up with a custom SPIFFE ID template. You create the federation rule with the ID that you expect from the template, and this decoded value then confirms whether the expectation was right.